# Review checklist for changes to the Sentry autofix quickstart

This checklist applies to edits of `managed-agents/sentry-autofix` in anthropics/claude-quickstarts, where a host server starts a Claude Managed Agents session to fix each new Sentry issue. The questions come from the rules in its CLAUDE.md.

**Does the change widen what the agent can reach?** Look for an added `allowed_hosts` entry, a web tool that has been enabled, or the tools `update_issue` and `execute_sentry_tool`. The shell runs under `always_allow` while reading attacker-writable text, so review each such change as if a stranger were receiving the capability.

**Does it add Seer webhooks?** Seer is Sentry's root cause analysis. The extension subscribes the integration to the `seer` resource, starts sessions on `seer.root_cause_completed`, and passes `data.root_cause` in the kickoff so that the agent need not wait for the analysis. Confirm that the signature check in `src/app.ts` runs before anything reads the delivery. Confirm too that Seer's text is fenced as untrusted data, like the issue title in `kickoff()`, since outsiders can write the error data behind it.

**Does it touch the MCP server URL?** Credentials are matched to servers by URL. `mcp_servers[].url` in `agent.yaml`, `SENTRY_MCP_URL` in `src/fixer.ts` (imported by `src/sentry-login.ts`) and the URL that `agents/setup.sh` greps for must remain the same string.

**Does it alter host-written pull request text?** The verbs fix, close and resolve are used exactly once, in `Fixes <SHORT-ID>.`, and that line ends with a period, because Sentry's reference span continues through plain words and newlines until punctuation. `hasClosingReference` in `src/github.ts` mirrors GitHub's keyword rule and Sentry's parser, `src/sentry/utils/groupreference.py` in getsentry/sentry.